**Where the credential sits in a reveal response**

After calling `POST /v1/tunnels/{tunnel_id}/reveal_token` on the Claude API, a developer needs the one value in the response that actually runs the tunnel: the connector token. That value is a credential and should be handled like one. It is found in the `tunnel_token` string of the returned `BetaTunnelToken` object, next to `id` and `type`. The call is part of the Tunnels API, a research preview that needs `anthropic-beta: mcp-tunnels-2026-06-22` and can change with no deprecation period.